Claude Fable 5.2 costs $8 per million input tokens and $40 per million output tokens at base price, which places it above three other Claude models. Claude Opus 5.6 is priced at $4 input and $20 output, Claude Sonnet 5.6 at $2 and $10, and Claude Haiku 5.5 from $0.10 and $0.50. All four models have a 1M-token context window and a 128K-token max output on the synchronous Messages API.